An engineer planning a high-volume ad system has two worries: that a language model at the core will be too slow for the load, and that wiring it in will consume months. Advolve co-founder João Sobreira addressed both for his digital marketing company, which builds on Claude. On scale, he said: "Since Claude powers our platform's central reasoning, we can efficiently manage millions of advertisements simultaneously due to its processing speed." On setup, he called the integration straightforward, and said it let the team turn immediately to building its specialized workflows and features. Both points are Sobreira's account of Advolve's experience, with processing speed named as the reason for handling millions of ads at once.